A policy engine built on Inference hooks enforces an organization's own rules before inference. Inference hooks are the Claude Enterprise feature in which Anthropic sends each governed request to the organization's AI security server and waits for an allow or deny verdict. The server holds the rule logic, and a denied request never reaches the model. Examples of such rules are model allowlists, project-scoped restrictions, and working-hours controls.